**Only 100 users came back. Where's everyone else?**

*We have far more members than that. Do I pass `page=2`?*

A page number isn't what `page` takes. The Claude API's List User Activity endpoint (`GET /v1/organizations/analytics/users`, Claude Enterprise plan, `read:analytics` scope) uses cursors: `page` is an opaque value that you copy from the `next_page` field of a previous response. You saw 100 rows because `limit`, the number of results per page, defaults to 100. It accepts 1 to 1000.

```
GET /v1/organizations/analytics/users?date=2026-02-10&limit=1000
GET /v1/organizations/analytics/users?date=2026-02-10&limit=1000&page={next_page}
```

In the second request, `{next_page}` stands for the cursor returned by the first. Pass it along unchanged rather than building or parsing it.